**I built a small tool as a Claude artifact and want to send it to my cousins. My understanding is that they can look at it without an account, but need to sign in for everything to work fully. Correct?**

Yes, that matches what Anthropic described in its June 25, 2025 announcement. An artifact, meaning an app, tool or game created through conversation with Claude, can be shared so that anyone can view it. To get the full experience, viewers sign in to a Claude account. That account can be on any plan, so your cousins do not need to be on the same plan as you.